**Which Merchkit plugin tools deal with attributes and attribute classes?**

The Merchkit plugin in the Claude marketplace lists eight tools in this area, four for attributes and four for attribute classes. The attribute tools are `create_attribute`, `get_attribute`, `list_attributes` and `update_attribute`. The attribute class tools follow the same pattern of names: `create_attribute_class`, `get_attribute_class`, `list_attribute_classes` and `update_attribute_class`. Both sets pair create and update with get and list. Attributes and attribute classes are part of the taxonomy and schema that Merchkit says you can inspect and edit through Claude.